**`placement: "full"` and `autoFocus` for Claude Code mods**

`placement: "full"` and the `Client` option `autoFocus` were added for mods in Claude Code 2.1.334 on December 1, 2026. Together they let a mod's pane fill the terminal in fullscreen mode, where it stays until the user presses Esc, while the mod's `Client` takes keys from the start.

```
placement: "full"
```